"The thinking lever," a session of Anthropic's Code w/ Claude 2026 event, is framed around a single question. Its description says that adaptive thinking and effort controls hand developers a new decision, which it phrases this way: "how much should Claude reason for a given task?" The choice is presented as one made in relation to a particular task, and as one that belongs to the developer.